Before-and-after test scores at a patent-search company looked odd. The C# service changed only its model, from Claude Opus 5 to Claude Opus 5.5, and the team believed it was comparing like with like.

The comparison crossed two effort levels. Effort sets how many tokens the model spends on a response, and the service never set `Effort` (the C# and Go spelling of `effort`). With the field absent, Claude Opus 5 and earlier Opus models run at `high`, while Claude Opus 5.5 runs at `medium`. The upgrade therefore lowered the level by one step.

Copying `high` across is not the recommended response. On Claude Opus 5.5, `medium` is the suggested starting point, and the model supports all five levels, from `low` to `max`. The team should try several of them on its own patent-search tasks and choose from those results.